Can a provisioning script define a new custom role for a Claude Enterprise (claude.ai) organization, or adjust an existing one? It cannot, because the Admin API exposes custom roles for reading only. Roles are defined in claude.ai organization settings, and some are provisioned by Anthropic. The script can still catalog the roles and their permissions: an organization-level Enterprise Admin API key with `read:members` is accepted by the endpoints under `/v1/organizations/rbac_roles`, which return the organization's own roles.